`cost_type` is a grouping on the cost endpoint of Claude Platform's Usage and Cost Analytics API:

```
GET /v1/organizations/analytics/cost?group_by[]=cost_type
```

With that grouping in place, charges for web search, code execution and session usage are returned as rows of their own. The values identifying them are `web_search`, `code_execution` and `session_usage`. As with every row from this endpoint, their `amount` is in cents.